**Long-lived client, short-lived projected token**

*My Python worker builds one Anthropic client at startup and runs for weeks. Should I rebuild it on a timer so it sees new Kubernetes tokens?*

There's no need. On every Workload Identity Federation exchange, the Anthropic SDK rereads `ANTHROPIC_IDENTITY_TOKEN_FILE`, so it picks up a rotated projected token automatically. Kubernetes service-account tokens, for example, rotate well before their `exp`.

With that variable and the other federation environment variables injected, a single client is enough:

```python
from anthropic import Anthropic

client = Anthropic()
```

One condition applies. Tokens with a `jti` claim are single-use by default, so the file must hold a new token before each refresh. Rereading an unrotated token fails with `jti_reused`.